**`bundle_id` and `purchase_id` on `platform_prepaid_credits_purchased`**

`bundle_id` and `purchase_id` are optional fields of the `platform_prepaid_credits_purchased` activity, which the Claude API returns from `GET /v1/compliance/activities` when prepaid credits are bought for an organization. `bundle_id` names the predefined credit bundle that was purchased, and applies when the purchase was of a bundle rather than a custom amount. `purchase_id` identifies the purchase that was paid, for example "cpur_01HX...". Either field can be null.